**`claude agents` flags added in Claude Code 2.1.142**

`claude agents`, the command that opens Claude Code's list of sessions, received eight new flags in version 2.1.142. They configure the background sessions that are dispatched:

```
--add-dir
--settings
--mcp-config
--plugin-dir
--permission-mode
--model
--effort
--dangerously-skip-permissions
```

All eight were introduced together in that release of Anthropic's agentic coding tool.